`stream.on("text", ...)` registers a listener for the `text` event on a Claude message stream in the Anthropic TypeScript SDK. The listener receives just the delta string, meaning the newest piece of response text. That is simpler than looping over events and filtering `content_block_delta` events for `text_delta` by hand.

```typescript
const stream = client.messages.stream({
  model: "claude-opus-5-6",
  max_tokens: 64000,
  messages: [{ role: "user", content: "Write a story" }],
});

stream.on("text", (delta) => process.stdout.write(delta));
await stream.finalMessage();
```